# How to change a litigation-legal practice profile

The litigation-legal plugin, part of Anthropic's claude-for-legal GitHub repository, is set up through a skill called `cold-start-interview`. The interview records a lawyer's risk calibration, landscape and house style in a file called the practice profile. The skill tells Claude to end setup by giving the file's location and saying that any answer can be changed later:

```
~/.claude/plugins/config/claude-for-legal/litigation-legal/CLAUDE.md
```

**For a quick change, edit the file.** The profile is plain text, so you can read it and edit it directly.

**For a single preference, ask in words.** You can say "update my playbook to prefer X" or "change my escalation threshold to Y", and the relevant skill is meant to write the change.

**To redo one part, name it:**

```
/cold-start-interview --redo <section>
```

**To repeat the whole interview:**

```
/litigation-legal:cold-start-interview --redo
```

**To reuse the profile on a new matter** (firm-associate and solo users):

```
/litigation-legal:cold-start-interview --new-matter
```

**To re-check what is connected:**

```
/litigation-legal:cold-start-interview --check-integrations
```

**Knowing when to change something.** The skill has Claude close with a note headed "Your practice profile learns." According to that note, when a skill's output feels off, the cause is usually a position that needs tuning, and the output will tell you which position it is. The note also makes a claim about time: "Ten minutes of setup gets you a working profile. A month of use gets you one that reads like you wrote it yourself."